A poller in the self-hosted Docker demo from Anthropic's claude-quickstarts repository serves one session at a time. The `ant` CLI stops a work item as soon as its `--on-work` script returns, so the demo's `on-work.sh` stays attached to the session's container until that container exits. Concurrency comes from running more pollers: start `./start.sh` in as many terminals, or on as many hosts, as the number of simultaneous sessions wanted. The self-hosted environment is a queue and spreads sessions across them.